Lunch orders surge at noon for a catering company whose menu assistant runs on Claude Opus 4.8. The company has a contract for front-of-queue handling, and the developer has sketched a retry that resends calls as ordinary traffic once that allowance runs out.

That retry duplicates what `service_tier="auto"` does on the Messages API. With `"auto"`, the default, a request uses Priority Tier capacity when it is available and falls back to the organization's other capacity when it is not.

```python
client = anthropic.Anthropic()

message = client.messages.create(
    model="claude-opus-4-8",
    max_tokens=1024,
    messages=[{"role": "user", "content": "Which trays feed 40 people?"}],
    service_tier="auto",
)
```

This Python SDK call can reach Priority Tier, where requests are prioritized over all others, only because the company already holds a capacity commitment. Service tiers are legacy, and commitments are no longer sold.